**What the Activity Feed leaves out for Claude Tag**

The Activity Feed records a Claude Tag change while the Compliance API is on for the organization. It records nothing in four cases:

- Changes made before the Compliance API was first turned on, or while it is off
- `GET` requests
- Requests that change nothing, unless they send a secret
- Requests refused before anything is stored

The request cases concern the Claude Tag API, which is in beta and available to Claude Enterprise organizations only.